A developer at a freight brokerage runs an agent that looks up carrier rates through a tool she wrote herself. One morning the agent asks for a rate and nothing comes back. She wants to tell quickly whether this is a known kind of stall or something new.

Her agent runs on Claude Managed Agents (beta, header `managed-agents-2026-04-01`) with a self-hosted sandbox, where a worker process on her own host claims queued sessions and runs them. The first thing to read is the state of the session. A custom tool call that never returns has a recognizable signature: the session sits `idle`, and its stop reason is `requires_action`. Seeing those two values while the rate lookup is outstanding narrows the search to two cases. Either the call is waiting for her tool confirmation, or no worker or client is serving the rate tool.